# Troubleshooting: rejected thinking options in Claude requests

**Symptom: `"updates"` is rejected as an unknown `display` value.**
The setting `thinking.display: "updates"` is a beta that exists only when the request carries `thinking-display-updates-2026-08-18`. Pass that value in the way your platform takes betas. The feature is offered on the Claude API, Claude Platform on AWS, Amazon Bedrock, Vertex AI and Microsoft Foundry. Its models are Claude Fable 5.2, Fable 5.1, Fable 5, Mythos 5.2, Mythos 5.1, Opus 5.6, Opus 5.5, Sonnet 5.6 and Sonnet 5.5 (with adaptive thinking).

**Symptom: a 400 after adding `effort` to a system message's `output_config`.**
This is per-message effort (beta `mid-conversation-output-config-2026-07-01`). First confirm that the model is Claude Opus 5, 5.5 or 5.6, Claude Fable 5.1 or 5.2, Claude Mythos 5.1 or 5.2, Claude Sonnet 5.5 or 5.6, or Claude Haiku 5.5. Then look at thinking, which must be on for two models: `between_tools` causes the 400 on Claude Sonnet 5.5, and `disabled` causes it on Claude Haiku 5.5.

**Symptom: the beta for block-binding controls is not accepted.**
Thinking block-binding controls are `thinking.block_binding` together with `input_transformations`. One beta name, `thinking-binding-controls-2026-08-01`, applies on the Claude API, Claude Platform on AWS, Bedrock and Vertex AI, but its placement varies:

- Claude in Amazon Bedrock and Vertex AI take it in the `anthropic-beta` header.
- Bedrock InvokeModel takes it in the `anthropic_beta` body field.

Support on Foundry is unconfirmed, meaning that it has not been verified either way. Wherever the header is rejected, fall back to strip-and-retry.

**Question: does history-editing enforcement apply to my account?**
On Claude Opus 5.6, Claude Sonnet 5.6, Claude Fable 5.2 and Claude Mythos 5.2, the enforcement for thinking blocks covers every account.